Binder Gauntlet (anthropics/life-sciences) can be applied to a user's own target by reusing the same design brief with their own construct, structures, reference panel and constraints. The guide says to run the controls, meaning known binders and non-binders of the target, first. A screen that cannot separate the target's known partner from a shuffled sequence will not say much about new designs. It also warns that when the known binders are antibodies, users should expect the screen to miss some of them, and it refers to §1 of `backtests.md` on this point.